Claude's voice mode differs by plan, as Anthropic set out on July 23, 2026. The Free plan includes Claude Haiku, one connected tool and all available languages. Paid plans can access expanded models and all of the user's connected tools, meaning services such as Gmail or Slack that have been linked to Claude. Voice conversations count toward regular usage limits.